Run history is a feature of scheduled deployments in Claude Managed Agents: a scheduled deployment keeps a record of its runs. Deployments are also a resource type that `ant apply` (CLI version 1.30.0 or later) manages from files. The lockfile that `ant apply` writes, `claude-lock.json`, serves a different purpose, which is recording the ID of the resource each file created along with the organization and workspace.